**Q: I work on editor tooling, and the name Model Context Protocol reminds me of the Language Server Protocol. I'm guessing one was modeled on the other. True? And when did it become public?**

Your guess is correct. David Soria Parra and Justin Spahr-Summers, who created the Model Context Protocol (MCP) at Anthropic, based its design on the popular Language Server Protocol. They open-sourced MCP in November 2024 with Anthropic's support, and the stated aim of releasing it openly was to ensure that the entire AI ecosystem could benefit. MCP is an open standard that defines how large language models communicate with external systems.